Assistant-message prefill is a Claude API technique in which the request ends with an assistant message that Claude is meant to continue. One use is feeding back a response that was cut off at `max_tokens` so that the model writes the rest. Prefill is accepted only on Claude Haiku 4.5 (`claude-haiku-4-5`), which is a legacy model. Sending a prefilled request to a current model, meaning Claude Opus 5.5, Claude Sonnet 5.5, Claude Fable 5.1 or Claude Haiku 5.5, produces a 400 error.